**Who may manage user profiles, and who may use them, on Claude Platform**

A user profile is the record that lets Anthropic tell one end customer's API traffic apart from yours and from your other customers' traffic. Two different activities need credentials: managing profiles, and sending a profile's `uprof_` ID on requests. Their requirements differ.

*Managing profiles.* Creating or managing a user profile takes an access token with the `workspace:developer` scope and a sufficient role. No Admin API key is needed. The role depends on who holds the credential:

| Holder | Accepted roles | Where the role is held |
|---|---|---|
| A person | developer, admin, owner, or primary owner | The organization |
| A service account | developer or admin | The organization or the workspace |

A workspace-level role is therefore enough for a service account, while the rule for a person concerns the organization role.

*Sending IDs.* Any credential that can call the Messages API works, provided that it comes from the organization that holds the profile. The organization matters in two cases that are easy to overlook.

The first is Claude Code and the Claude Agent SDK. When either one sends a user profile ID, it should authenticate with a credential from the organization that created the profile. A claude.ai login is not the credential to use.

The second is a company with two organizations of its own, such as one on the Claude API and one on Claude Platform on AWS. Common ownership doesn't make profiles portable. A request from one organization that names the other's profile can fail the ID check with a `400` error of type `invalid_request_error`. The Anthropic account team can have one organization share its user profiles with the other.